For tracking memory stores with the Claude API's beta webhooks, three event types exist: one for creation, one for archiving and one for deletion. A handler reads `memory_store_id` rather than the deprecated `id` to find the store, and it also gets `organization_id` and `workspace_id`. The value `memory_store.created` maps to `BetaWebhookMemoryStoreCreatedEventData`, `memory_store.archived` maps to `BetaWebhookMemoryStoreArchivedEventData`, and `memory_store.deleted` maps to `BetaWebhookMemoryStoreDeletedEventData`.

```text
type: "memory_store.archived"
memory_store_id: string
organization_id: string
workspace_id: string
id: string
```